Exposure, responding, insurance tender and reserves (where applicable) are the words a defense lawyer will meet when calibrating Anthropic's litigation-legal plugin. A plaintiff lawyer meets a different set: case value, asserting, contingency and the SOL cliff, where SOL stands for statute of limitations. Someone who works both sides, or whose side varies, has a default recorded, and the skills that handle individual matters can re-ask. This routing of vocabulary by side happens in the `cold-start-interview` skill of the anthropics/claude-for-legal repository.